**If I store an API key as an environment variable credential in a Claude Managed Agents vault, is it impossible for the sandbox to ever see the real value?**

Not quite impossible. An `environment_variable` credential is substituted at egress, meaning the real secret is swapped in as traffic leaves the sandbox, and code running inside sees only a placeholder. The exception is a service that sends the secret back: if a response echoes the key, the sandbox sees it.

This credential type is meant for non-MCP services, such as a CLI, an SDK or a direct API call. Create it with `client.beta.vaults.credentials.create` and attach the vault to the session via `vault_ids`.